Priya maintains a small app for a catering company. She wants Claude to read a client's event brief, draft a menu, check it against the stated budget and revise it. She keeps packing all of this into one long prompt, and the job does not fit into a single request.

Applications built with Claude often hit tasks like this, and there are two strategies for complex, multi-step processes: workflows and agents. With a workflow, Priya writes a series of calls to Claude that follow steps she has decided in advance. With an agent, she gives Claude a goal and a set of tools, and Claude works out how to reach the goal with them. Both move the task beyond one request. Since Priya can already list her four steps in order, a workflow is the strategy that fits her menu feature.